**Q: Where did Remotion come into the Claude Fable launch video?**

A: It was used for a prototype that tested an idea. Anthropic's Thariq Shihipar wanted Claude to create a UI timed with the words he was saying in the video, but he wasn't sure that was possible. To see if it would work, he asked Claude to create a prototype video using Remotion and a transcription. He describes this step in "A field guide to Claude Fable 5: Finding your unknowns", dated July 6, 2026, where he explains how the launch video was edited end-to-end using Claude Code.